To see from Terraform whether Anthropic's human review applies to a Workspace, and where its retained inference data and transcript copies are sent, put `efs-2026-10-01` in `betas`:

```hcl
data "anthropic_beta_workspaces" "all" {
  betas = ["efs-2026-10-01"]
}
```

Without that value, the Anthropic Terraform provider's `anthropic_beta_workspaces` data source does not read `inference_data_privacy`, the attribute that holds this information. Of its nested attributes, `safeguards_storage` is present whether or not External Storage is enabled for the organization, while `human_review` and `transcripts_storage` are filled in only when their features are enabled.